**Q: I'd love for my agent to just run every morning without me kicking it off. Do I need to set up my own cron server to call Claude Managed Agents?**

No external scheduler is needed. Claude Managed Agents has scheduled deployments, launched around June 2026. A deployment starts sessions (running instances of your agent) autonomously on a recurring cron schedule, and it is fully hosted by Anthropic. You create one with a single call to `POST /v1/deployments`, and its ID carries the prefix `depl_`.

An organization can have up to 1,000 deployments. If you need more than that, contact support.